# From finding to alert: the order of events in a Claude Security workflow

The Claude Security plugin's GitHub Action can record its findings as GitHub code scanning alerts.

**Before the run.** The workflow needs `security-events: write` in `permissions`. The scheduled workflow also needs `actions: read`.

**The action step.** The scan runs, and `fail_on` determines which findings fail the job: `confident-high`, `high` (the default), `medium`, `any` or `never`. Scheduled and manual runs use `scheduled_fail_on`, which follows `fail_on` unless it is set.

**Finding the report.** A step placed after the action reads the report directory from `$RUNNER_TEMP/claude-security-report-dir` and builds the path to `CLAUDE-SECURITY-RESULTS.sarif`.

**Uploading.** A final step passes that file to `github/codeql-action/upload-sarif@v4`. Both added steps use `!cancelled()`, so they run even when findings have failed the job.

```yaml
      - name: Find the report
        id: claude-security-report
        # Runs even when the job fails on findings.
        if: ${{ !cancelled() }}
        run: |
          REPORT="$(cat "$RUNNER_TEMP/claude-security-report-dir" 2>/dev/null || true)"
          echo "sarif=${REPORT:+$REPORT/CLAUDE-SECURITY-RESULTS.sarif}" >> "$GITHUB_OUTPUT"

      - uses: github/codeql-action/upload-sarif@v4
        if: ${{ !cancelled() && steps.claude-security-report.outputs.sarif != '' }}
        with:
          sarif_file: ${{ steps.claude-security-report.outputs.sarif }}
```

**Later scans.** An alert can close because a subsequent scan did not report it again. For that reason, after some scans whose own records show a gap, the action gives these steps no report. The `sarif` output is then empty and the upload step is skipped. The job's log states the reason.